Silence from the Anthropic SDK in your observability platform can often be traced to the order of startup code, because OpenTelemetry's tracer provider (the object that creates spans) needs registering ahead of the first SDK call. If the order is right, confirm that the latest SDK is installed, for example with `npm install @anthropic-ai/sdk@latest` in TypeScript. Then inspect the environment for a value of `false` in the variable `ANTHROPIC_OPEN_TELEMETRY`.